Billed-but-failed spend is the cost of calls in a Claude app eval that completed and were charged although the attempt ended as an error. It is still spend. The runner keeps the attempt's `usage` on its error row in the errors sidecar when the call completed, and any accounting of what the run cost has to include that `usage`.